**Q: How do I tell whether Claude Code is still following my PR, and if not, why it stopped?**

The follow-up is called a watch, meaning Claude's continuing work on a pull request after `/ship`'s review or after you type `/steward`. To see if it's still active, wait until Claude is idle and type `/tasks` in a terminal session. When a watch ends, Claude Code prints a line beginning with `Stopped watching`, and the explanation comes after the word "because". That same line sometimes includes a command as well. If it does, typing that command starts the watch again.